**`ANTHROPIC_BEDROCK_BASE_URL` and `ANTHROPIC_BEDROCK_MANTLE_BASE_URL`**

`ANTHROPIC_BEDROCK_BASE_URL` overrides the Amazon Bedrock endpoint URL that Claude Code calls. Use it for custom Amazon Bedrock endpoints or when routing through an LLM gateway. `ANTHROPIC_BEDROCK_MANTLE_BASE_URL` is a separate Claude Code environment variable that overrides the URL of the Amazon Bedrock Mantle endpoint. The URL in this example is a placeholder.

```bash
export ANTHROPIC_BEDROCK_BASE_URL="https://gateway.example.com"
```